Before recommending an add-on to his students, a community college programming instructor named Rafael wants to know exactly what comes in the package. His course covers Microsoft technologies, and he is considering the Microsoft Docs plugin for Claude.

Besides its search and fetch tools, the Microsoft Docs plugin includes three skills, each aimed at a different kind of task. Their names are `microsoft-docs`, `microsoft-code-reference` and `microsoft-skill-creator`.

The `microsoft-docs` skill guides documentation lookups, which suits students reading about concepts and following tutorials. The `microsoft-code-reference` skill validates SDK code against official API references and working examples, which suits students checking an assignment. The `microsoft-skill-creator` skill helps build custom knowledge packages for a specific Microsoft technology, mixing local reference content with dynamic documentation lookups. All three come with the one plugin.